`refusal` is the `stop_reason` that the Claude Messages API returns when Claude declined to respond. It arrives on a successful response and is not an error, so error handling alone won't catch it. Two steps follow: read the response's `stop_details` field, then retry the request on a fallback model. A request that enables Resumable Messages (beta) handles `refusal` through the Resumable Messages procedure instead.